**Finding out which container a request used and when it expires**

After a Claude Messages API request runs a container tool like code execution, a developer may want three things: the container's identifier, its expiry time, and the list of skills that were loaded into it. The response reports them as `id`, `expires_at` (formatted as a date-time) and `skills` (an array that can also be null). All three sit inside one nullable object on the `Message` response, which is populated when such a tool was used. That object is named `container`.